A fund administrator has a batch of investor statements that another system generated overnight, and she wants a second check on them before they go out to the fund's limited partners. Anthropic's GitHub repository anthropics/financial-services includes a template built for that moment: Statement Auditor, with the slug `statement-auditor`.

Statement Auditor is a managed-agent template that audits pre-generated LP statements before distribution. Its input is statements that already exist, and its place in the workflow is between their generation and their release. It lives at `managed-agent-cookbooks/statement-auditor` in the repository. The agent recommends pass or hold, and IR distributes the statements after human sign-off.